At `session.append`, Claude Code's sec-default mod keeps four kinds of conversation row as made by continuing past the user tier, where a person's plugins sit. They are rows the engine injects for the model (the `attachment` and `hook-context` doors), a compaction's rows (the `compaction` door), a skill's body as the Skill tool hands it over (the `tool-message` door, that tool's rows alone), and notes an organization's plugin appends. Every other row passes as the hook chain leaves it, including prompts, responses, tool results, notes of a person's plugin and engine-made notes such as a Stop hook's feedback.